**Q: New user here! How do I see what Claude Duet has been up to, and what does it hang on to about me?**

Open its task list. It shows what Claude Duet, Anthropic's proactive agent, has done and is doing, and each task has its own page. You can also steer it in the middle of a task. To carry context from one task to the next, it keeps your conversation history and its memory until you delete your Claude Duet data, which you can do anytime from the app's settings. Claude Duet also uses the memory from your Claude account, so details Claude remembered from your earlier chats are visible.